# On-call card: three Claude API data handling responses and the first move for each

Read the status code, the error type, the message and the requested model together. Covered Models are the Claude models that require 30-day data retention unless your organization qualifies to use them with zero data retention.

**400 `invalid_request_error` about retention**

Claude Fable 5, Claude Fable 5.1, Claude Fable 5.2 and Claude Opus 5.6 answer this way when your data retention configuration falls short of the model's requirement:

```json
{
  "type": "error",
  "error": {
    "type": "invalid_request_error",
    "message": "In order to access this model, your organization or workspace must have data retention enabled."
  }
}
```

First move: look at the retention setting of the workspace that sent the request.

**404 `not_found_error` from Claude Mythos 5, 5.1 or 5.2**

For these three models, an unmet retention requirement appears as a 404 in place of the 400. The code is ambiguous, since it can also mean that you have no access to the model.

First move: ask your account team to confirm access. Leave retention unchanged until they answer.

**400 `invalid_request_error` that names features**

An organization with HIPAA readiness enabled receives this when the request includes features that aren't eligible under that arrangement:

```json
{
  "type": "error",
  "error": {
    "type": "invalid_request_error",
    "message": "The requested features are not available for HIPAA-configured organizations: code_execution."
  }
}
```

First move: take out the features that the message lists and retry. A workload that depends on them and doesn't require HIPAA readiness belongs in a separate organization.

Both 400 responses share a status and an error type, so an alert keyed on those two values alone can't separate them. Put the `message` text in the alert.